**Does `running` mean the agent is still working?**

Not always, when a Claude Managed Agents (beta) session has async tools turned on. The status can persist even though the agent has stopped because of a model refusal or an error. What keeps it there are open scripts: the short programs the agent writes to make its tool calls. A client shouldn't read the `running` status alone as proof that the agent's turn is still going.